AWS credentials, not an Anthropic API key, authenticate the curl request that reads a workspace's rate limits on Claude Platform on AWS. The access key ID and secret access key are passed with `--user "$AWS_ACCESS_KEY_ID:$AWS_SECRET_ACCESS_KEY"`, and curl signs the request for the service named `aws-external-anthropic` in the region held by `$AWS_REGION`. The signing scheme is AWS SigV4, switched on for the List Workspace Rate Limits call with `--aws-sigv4 "aws:amz:$AWS_REGION:aws-external-anthropic"`.